The Latest release channel of Claude Desktop, which gets fixes sooner than the default Stable channel, is available in Claude for Mac and Claude for Windows. Anthropic's changelog entry of November 17, 2026 lists two exceptions. Latest is not available on Microsoft Store installs, and it is not available on computers where IT has set a Claude policy.